# How to share a chat in Claude

Every chat with Claude starts out private, and it stays that way until you choose to share it. Sharing produces a snapshot, which is a copy of the conversation that other people open through a direct link.

**Create the link**

1. Open the chat you want to show someone.
2. Click "Share" in the upper right corner of the chat.
3. A pop-out appears with its own "Share" button. Click it to create the shareable link.
4. Send the link to the people who should read the conversation.

**Who can open it**

After the second click, anyone who has the link can view the snapshot. Team and Enterprise plans work differently, because public sharing isn't available on them. A Team or Enterprise user can by default share a chat only with other members of the same organization. An admin can additionally let users invite specific people from outside the organization.

**What readers get**

The snapshot holds every message sent up to the moment of sharing, along with any artifacts from that part of the chat. Read back through the whole conversation before you share, since early messages are included as well as the final answer. You can keep working in the same chat afterward: whatever you send after sharing remains private by default and is not part of the snapshot your readers see.